The effort setting on Claude Platform governs the number of tokens that Claude spends on a response, and it trades thoroughness against token efficiency. Per-message effort extends the setting to conversations in progress. A per-message `output_config` changes the effort level for later turns, and making the change this way keeps the prompt cache, the stored prompt prefix that is reused to reduce processing time and cost.